**Limits on message reads: the first check for occasional 404s**

The limits on message reads are what to check a request against when some, but not all, Safety Cases API message reads return 404. A message read is a request to read a flagged message. After that check, try the request again later, since this error can be temporary. A message that you still can't read has to be investigated another way.